**Q: How do I check whether my account is in the Cyber Verification Program? I'm new to Claude Code and can't find where to look.**

Type `/access` in a Claude Code session:

```
/access
```

The command arrived in Claude Code 2.1.335 on December 3, 2026. It lets you view the verification programs that your claude.ai account is in, and the Cyber Verification Program is one example of such a program. The release described `/access` as a way to view those programs.

If Claude Code doesn't offer the command, run `claude --version` in your shell. A version earlier than 2.1.335 predates the release that added `/access`.